# Change ticket: rolling a Docker Compose installation back to 0.16.x

**Product:** self-hosted Claude Managed Agents on Docker Compose.
**Situation:** an encryption key was added during the upgrade, and the team now wants the earlier 0.16.x release back.

**Risk 1: the old release has no key.** Its Compose log would say `no encryption key is configured`. Supplying the key is only half of the work, because a server that holds a key can't use secrets that are still unencrypted. The plan therefore includes `reseal`, which encrypts the remaining ones.

**Steps, in order**

1. Find the `CMA_STORE__CREDENTIALS_ENCRYPTION_KEY` line in the new `.env` and copy it into the old `.env`.
2. From the old Compose directory, run `docker compose down`.
3. From the new Compose directory, bring up the server and reseal:

   ```bash
   docker compose up --build -d cma-server
   docker compose exec cma-server sh -ec '
     case "$(uname -m)" in x86_64) plat=linux_amd64 ;; aarch64) plat=linux_arm64 ;; esac
     exec "/opt/cma-server/bin/$plat/cma-server" reseal -config /etc/cma-server/config.yaml'
   ```

   The `case` statement selects the `linux_amd64` binary on x86_64 machines and the `linux_arm64` binary on aarch64 machines.
4. Redeploy the old release.

**Risk 2: sessions from the newer release.** Releases 0.16.x and earlier can't always pick up a session that a newer release served. Users whose session fails should open a new one.

**Notice for users**

- If every turn fails with `model_request_failed_error`, the session is recoverable and can continue after the next upgrade. On the Claude API the message reads `The block is bound to a different conversation`. Other providers produce `the model request failed with status 400`.
- If the session fails with `unknown_error`, it has ended, and it can't continue.